Scraping package registries has become a chore for the maintainer of a hackathon's setup page. To tell participants which Anthropic tools to install, her script visits PyPI, npm, NuGet, RubyGems and several other sites, each with its own layout.

A single request can replace all of that. Anthropic publishes the latest versions of the `ant` CLI and of its client SDKs for the Claude API as one JSON file:

```bash
curl https://platform.claude.com/docs/sdk-versions.json
```

The file carries the latest version of the `ant` command-line tool and of the SDKs for Python, TypeScript, C#, Go, Java, PHP, Ruby, and Rust (in beta). Because it is JSON, a program can read it without parsing web pages. The maintainer fetches it when the setup page is built and fills in the version numbers from the result.